Anthropic's Founder's Playbook advises founders of AI-native startups to define their architecture before they build. Before Claude Code writes a line of production code, the founder uses Claude to define and document the decisions governing the MVP (minimum viable product): the patterns to follow, the dependencies to avoid, and the tradeoffs being made and why. Without these guardrails, the guide says, each session starts from scratch and Claude Code must infer its own structural assumptions. The codebase then works but is structurally incoherent, wastes time and tokens, and sooner or later collapses, forcing a rebuild from scratch.